Which block gets cached when the developer doesn't choose one? In Claude API prompt caching, it is the last cacheable block in the request, provided the request carries `cache_control: { type: "ephemeral" }` as a top-level parameter of `client.messages.create`. A team adding caching to a TypeScript service for the first time would normally begin here, because this mode, named automatic caching, is the recommended one.

```typescript
await client.messages.create({
  model: "claude-opus-5-6",
  max_tokens: 16000,
  cache_control: { type: "ephemeral" },
  system: "You are an expert on this large document...",
  messages: [{ role: "user", content: "Summarize the key points" }],
});
```